AWS doesn't necessarily offer the Amazon Bedrock zero data retention (ZDR) program for end customers to every account, and the AWS CLI tells you when you apply. An account that isn't offered the program gets a `ResourceNotFoundException`; pass its AWS account ID along to your Anthropic account team. A successful request comes back with an `applicationToken`. The call that produces either outcome is this one:

```bash
aws bedrock start-trusted-access-program-account-application \
  --program-identifier anthropic-zdr-platform \
  --region us-east-1
```